**Q: I accidentally billed someone twice in GoHighLevel. I've heard the Invoices & Payments for GoHighLevel plugin shows the invoice before it cancels anything. True?**

True. The plugin's `void-invoice` skill voids a GoHighLevel invoice that is wrong, double or no longer needed, and a duplicate bill like yours is the double case. Before voiding, it shows exactly which invoice it is and what follows from voiding it. The skill's description says to use it when someone says void, cancel, delete, remove or take back an invoice. It is included in Invoices & Payments for GoHighLevel, a MakeBox plugin listed in the Claude plugin marketplace.